**Q: Hi! Fairly new to contributing here. I assumed I could just run the test script in anthropic-sdk-php with nothing else going. Is that enough?**

For most tests, no. The Anthropic SDK for PHP repository runs its tests with `./scripts/test`, but most of them require a mock server set up against the OpenAPI spec. The contributing guide points to Prism (the stoplightio/prism project on GitHub) for that server. Start it with `npx`, giving it the path to the spec file:

```sh
$ npx prism mock path/to/your/openapi.yml
```

Here `path/to/your/openapi.yml` is a placeholder for your own spec's location. With the mock server set up, run the suite:

```sh
$ ./scripts/test
```